**I'm estimating the work for our 0.x to 1.x upgrade of the `anthropic` Python package. We set headers in about forty places, and I heard header matching changed. Should I budget for rewriting all of them?**

Probably not. Version 1.x matches header names case-insensitively, and for most code that means no edit. Read through your forty call sites looking for two patterns, and fix only those:

1. **One header name written in two casings, where the code depended on both lines being sent.** The later entry now replaces the earlier one. Send a single comma-joined value instead.
2. **Header values of type `bytes`.** These now raise an error. Call `.decode()` on them.

Any call site that shows neither pattern can stay as it is.